**Is there something in the Claude marketplace for working with Superhuman Docs?**

Yes. The Claude marketplace lists a plugin called Superhuman Docs at claude.com/marketplace/plugins/superhuman-docs, under the tagline "Create, search, update docs and tables". A plugin here is an add-on that links Claude to another product, and the listing offers an "Add to Claude" button for it. The listing describes the purpose as connecting Claude with Superhuman Docs so that your docs, tables and data come into your AI workflow. The tagline's three verbs summarize the scope: making new material, finding existing material, and changing what is already there.